A graduate student writing a paper on nonprofit management wants a real example of a foundation that used AI to make its checks of applicants' finances more uniform. One such example is the Patrick J. McGovern Foundation (PJMF), the subject of a Claude Enterprise customer case study on claude.com. The case study lists PJMF as a small organization in North America and describes it as a global philanthropy focused on AI and data for good. Its tool, Grant Guardian, uses Claude to standardize financial due diligence, meaning the review of a nonprofit's finances before a grant is awarded. The example suits the student's paper because the case study presents Grant Guardian as turning inconsistent manual work into standardized analysis for grant makers who evaluate nonprofits.